Planning with Claude Fable 5.2 and then leaving it to run alone are two stages that can use different effort levels, for instance `medium` for the planning and iteration and a higher level for the long, unattended stretch. Effort controls thinking, tool calls, turn time, and token use. Making that switch inside one conversation while keeping the prompt cache is the job of per-message effort, a beta feature that uses the `mid-conversation-output-config-2026-07-01` header. Not every platform offers it.